How far a waiver reaches depends on which privilege is at stake. With attorney-client privilege the reach is often wide: under subject-matter waiver, related communications on the same topic can be swept in as well. With work product the waiver tends to be more limited in scope. This is the account given to Claude by the privilege-log-review skill, a first-pass log review skill that Anthropic publishes in the litigation-legal plugin of its claude-for-legal GitHub repository.